**Our scripts call Claude Code with `-p` and a specific model. Would we notice if that model got deprecated or swapped for a newer one?**

Claude Code 2.1.183 added a warning for this. It appears when the model you requested is deprecated or when it is automatically updated to a newer model. In print mode, the mode you get with `-p`, the warning is shown on stderr, so that is the stream your scripts should capture. The warning also covers models set in agent frontmatter, meaning a model named in an agent's definition gets the same notice.